**Worked example: reviewing a small MCP server against the SDK v2 checklist**

This sample server comes from the Node/TypeScript SDK v2 guide in Anthropic's mcp-builder skill (anthropics/skills), which also supplies a quality checklist for Model Context Protocol (MCP) servers.

```typescript
import { McpServer } from "@modelcontextprotocol/server";
import { serveStdio } from "@modelcontextprotocol/server/stdio";
import * as z from "zod/v4";

function createServer(): McpServer {
  const server = new McpServer({ name: "example-mcp-server", version: "1.0.0" });

  server.registerTool(
    "example_greet",
    {
      title: "Greet",
      description: "Greet someone by name",
      inputSchema: z.object({ name: z.string().describe("Who to greet") }),
      annotations: { readOnlyHint: true }
    },
    async ({ name }) => ({ content: [{ type: "text", text: `Hello, ${name}!` }] })
  );

  return server;
}

serveStdio(createServer);
console.error("example-mcp-server running on stdio"); // stderr: stdout carries the protocol
```

Nothing here is imported from `@modelcontextprotocol/sdk/...` or `zod/v3`, both of which the checklist rules out. The matching `package.json` should depend on `@modelcontextprotocol/server` in place of `@modelcontextprotocol/sdk`, and on `zod` `^4.2.0` or later.

Each call to `createServer()` produces a new `McpServer` with the tool registered inside, as required. A shared client would go at module scope.

The name `example_greet` is snake_case with a service prefix, and the tool has a `title`, a `description` and `annotations`. A reviewer would still ask whether the description says when to use the tool, whether the annotations are correct, and whether the tools support complete workflows instead of only wrapping API endpoints.

The input is a Zod object schema with `.describe()` text. The checklist also asks for constraints, and for `z.strictObject` where unknown arguments should be rejected.

Logging goes to stderr, because a stdio server must leave stdout untouched. An HTTP server would instead need to keep Host/Origin validation and add bearer auth when exposed beyond localhost.